A security architect has to fill in one box on a review form for a new Agent SDK service: "What can make this system do something nobody intended?" Her first draft lists only outside attackers.

For Claude Code and Agent SDK deployments, the threat model has two causes. One is prompt injection, which means instructions embedded in the content that the agent processes. The other is model error, which needs no attacker at all. Either can lead an agent to take unintended actions. Anthropic designs its Claude models to resist this, and the model overview and the system card for the specific model she deploys give the evaluation details. Defense in depth, the layering of several controls, is still good practice, so her form should list both causes along with the controls placed around the agent.